**PDF support and visual content**

PDF support in the Claude API covers more than the words in a document. Since an image of every page is delivered to the model, a prompt can ask for insights on charts, diagrams and other non-textual elements. Active Claude models, including `claude-opus-5-6`, can draw on both the textual and the visual content of the PDF when writing a response. The feature relies on vision capabilities, so the limitations of other vision tasks apply.